**Four reasons a new pull request gets no review**

A newly opened GitHub pull request may get no check run from Claude for several reasons. It may be a draft, and drafts aren't reviewed. Its repository may use the Manual trigger, which waits for a "@claude review" comment. The repository may not be listed and enabled in admin settings, or the Claude GitHub App may have lost access to it. Team and Enterprise organizations should rule out each one when Code Review for Claude Code doesn't start.